**The customer has credits, but the Claude API still refuses**

A customer might report that their balance is above $0 USD, or that they bought credits a moment ago, while requests that you bill to them keep failing. Both reports are compatible with the refusal. Certain credits aren't usable for requests made through Claude Platform linked billing (beta), and newly purchased credits may not have applied yet, which calls for a later attempt. The response in either situation is HTTP `402` with the code `linked_organization_spend_limit_reached`.